**Is there a UI for a self-hosted Claude Managed Agents server?** *Our support engineers browse agents in the Claude Console today, and I want to tell them where to look after we self-host.*

Send them to the console on your server. A self-hosted server keeps its resources in its own database, and those resources don't appear in the Claude Console. An engineer who opens the Claude Console to find an agent or memory store created on your server won't see it there, even though it was created correctly. Update any internal runbooks so that viewing self-hosted resources means opening the console that your server runs.